# Winding down a pilot: what stops and what stays

Suppose a month-long trial of a competitor-news agent is ending. It ran as a scheduled deployment, the beta feature of Claude Managed Agents that starts sessions on a recurring cron schedule. Closing the pilot involves three separate things.

**The schedule.** If the team may revive the pilot, pause it with the Python SDK:

```python
client.beta.deployments.pause(deployment.id)
```

The deployment's `paused_reason` becomes `{"type": "manual"}` and later scheduled triggers are suppressed. If the decision is final, `client.beta.deployments.archive(deployment.id)` ends the schedule. That step cannot be reversed, and an archived deployment accepts no further modification.

**Work in progress.** A pause looks forward only. A session that an earlier deployment run started carries on after the pause, so the agent may still be active when the call returns.

**Stored transcripts.** Sessions are stateful resources, and their transcripts persist until they are deleted. A month of runs therefore leaves transcripts that the team deletes if it no longer wants them.

This persistence sits alongside the data-handling status of Managed Agents, which covers `/v1/agents`, `/v1/sessions` and `/v1/environments`. Zero data retention (ZDR) is not available, apart from self-hosted Managed Agents under Legacy ZDR. HIPAA eligibility is not available either, and that holds for every Managed Agents sub-feature, scheduled deployments among them.